**We're launching in Swahili, Yoruba and Bengali, possibly on Claude Haiku 5.5. How close to English are those three?**

They have the widest gaps to English among the languages in Claude's published zero-shot Global-MMLU results. Each figure is a percentage of the same model's English score:

| Model | Yoruba | Swahili | Bengali |
| --- | --- | --- | --- |
| Claude Haiku 5.5 | 87.0% | 94.0% | 95.4% |
| Claude Sonnet 5.6 | 95.0% | 97.7% | 98.0% |
| Claude Opus 5.6 | 97.2% | 98.4% | 98.8% |
| Claude Fable 5.2 | 98.5% | 99.2% | 99.2% |

On Claude Haiku 5.5, Yoruba sits 13 points below English and deserves your closest testing. The numbers compare languages within a model and don't rank the models, and gaps under roughly 1 percentage point count as noise.